A Compliance Access Key authenticates calls to the Compliance API session endpoints, which list sessions and return transcripts for Claude Enterprise organizations. The key has to hold the `read:compliance_user_data` scope. Because the chat, file, and project endpoints of the Compliance API rely on that very key and scope, reaching the session endpoints calls for no additional key, no extra scope, no setting change and no client update.